**Q: I'm writing a follow-up step after the Claude Security GitHub Action. If the verdict file says `findings=0`, the scan came back clean, correct?**

No. A line of `findings=0` alone does not show a clean scan, so do not build your step on that single check.

The Claude Security action writes its result to `$RUNNER_TEMP/claude-security-verdict` as plain `key=value` lines. The key `verdict` holds either `pass` or `fail`. The keys `findings`, `critical`, `high`, `medium` and `low` hold counts, and they count the findings that are in the verdict. A later step in the job can read the file like this:

```bash
cat "$RUNNER_TEMP/claude-security-verdict"
```

The file gives you the outcome and a severity breakdown, but a zero total by itself is not evidence that the code was scanned clean.